Two engineers on a payments team disagree. Aisha wants fewer interruptions from Claude Code. Ben assumes that the option with fewer prompts must also let shell commands write to more folders and reach more servers, so he insists on the other one.

Ben's assumption is wrong. In Claude Code's Bash sandboxing, which limits where Claude's shell commands can write and connect, a sandbox mode sets how often Claude Code asks you to approve sandboxed commands. The two sandbox modes, **Sandbox commands, with regular permissions** and **Sandbox commands, with auto-allow**, apply the same limits.

Their real choice is about review. Regular permissions suits someone who wants to keep reviewing commands. Auto-allow gives fewer prompts, and commands can then change or delete files in writable folders with no prompt. Either mode can be picked in `/sandbox`.